**Am I right that I don't have to set a beta header myself when using `anthropic_beta_claude_tag_bundle_target`?**

Yes, as far as the resource's own beta value goes. This resource in the Anthropic Terraform provider, which attaches a Bundle to a Slack channel or workspace, always sends `experimental-claude-tag-2026-10-21` in the `anthropic-beta` header, so you do not need to list that value.

When you need more values in the header, the resource has an optional `betas` argument of type List of String. Whatever you put there is sent in addition to `experimental-claude-tag-2026-10-21` and in addition to the `betas` configured on the provider. The list adds to those values and does not replace them.